The reliable knowledge cutoff of a Claude model is the date through which its knowledge is most extensive and reliable. For Claude Haiku 5.5 that date is June 2026, and its training data cutoff is June 2026 as well. Claude Fable 5.2 shares the June 2026 reliable knowledge cutoff, whereas Claude Opus 5.6 and Claude Sonnet 5.6 reach October 2026.